Priya has just joined a team that uses Claude Code, and she wonders whether one assistant can check security while another writes tests, without either crowding out her main conversation. The concept she needs is the subagent. Anthropic's claude-plugins-official GitHub repository holds the claude-code-setup plugin, whose claude-automation-recommender skill ships with a reference file called subagent-templates.md. That file defines subagents as specialized Claude instances that run in parallel. Each one has its own context window and its own tool access. The reference calls them ideal for focused tasks of three kinds: reviews, analysis and generation. For Priya, a security check is a review task and test writing is a generation task, so both fit that description.